For two weeks, a developer at a language-learning app company has been messaging colleagues one by one: "Could you put the squad label on your Claude project? I can't open it." Many of the projects are private to their creators.

In claude.ai, that chasing is unavoidable, because setting a project's tags there is limited to people who can edit the project. The Claude Admin API offers another route for project tags (beta, header `ce-project-tags-2026-10-09`), each of which is a tag key with a value. An Admin API key that holds the project tag scopes can read and set tags on projects throughout its organization, and private projects are included.

The developer calls `GET` or `POST` on `/projects/{claude_project_id}/tags` under `https://api.anthropic.com/v1/organizations/apps`. One exception remains: some projects return a `404` error and are beyond the key's reach, so the script should record those.